**How to turn a Figma design into code with Claude Code**

Claude Code can reach Figma design files directly through the Figma plugin, which appears in the Claude plugin marketplace on claude.com and is meant to close the distance between design work and development work. The plugin supports both the Figma desktop app and Figma's cloud server.

**Basic method: share a link and ask.** Give Claude the URL of the Figma design and ask it to implement that design. The plugin's marketplace listing offers this example prompt, where the bracketed text is replaced by the actual link:

```
Implement this Figma design: [paste Figma URL]
```

**Command method.** The plugin also provides a slash command for implementation:

```
/implement-design
```

This command translates Figma frames into code, and it does so using the design system of the project being worked on.

**A narrower request.** A full implementation is not the only thing a user can ask for. The listing includes an example prompt that retrieves one kind of value from a design file:

```
Extract the color variables from this design file
```

The first prompt and the `/implement-design` command both concern producing code from a design. The color prompt concerns reading information out of the design file. All three depend on the plugin's direct connection between Claude Code and Figma.